**Briefing: the Docling MCP plugin**

Docling MCP is a plugin listed in the Claude marketplace on claude.com, at the address https://claude.com/marketplace/plugins/docling-mcp. The listing credits the Docling team as its maker.

The plugin is an MCP server, and its stated purpose is document processing and analysis. Its full description on the listing reads: "Docling MCP Server - Document processing and analysis with remote API and local conversion support". That description names two forms of support side by side. One is a remote API, and the other is local conversion, and Docling MCP offers both.

Each of these points sits alongside a label about the developer. The listing gives Docling MCP a developer tier of Verified. Anthropic's marketplace explains the tier in one sentence: "Verified plugins come from developers whose identity Anthropic has verified." In this case the developer is the Docling team, so the Verified label indicates that Anthropic has confirmed the identity of the team behind the plugin. As worded, the label concerns who made the plugin.

On the listing page, an "Add to Claude" link opens in a new tab.